Subtitling a documentary series into six languages keeps a Claude Fable 5 agent busy all afternoon. The editor wants each finished episode's title translations word for word right away, but the agent currently has to end its turn to deliver anything.

For long, asynchronous agents, Anthropic recommends a client-side send-to-user tool, which delivers messages verbatim without ending the turn:

```json
{
  "name": "send_to_user",
  "description": "Display a message directly to the user. Use this for progress updates, partial results, or content the user must see exactly as written before the task finishes.",
  "input_schema": {
    "type": "object",
    "properties": {
      "message": {
        "type": "string",
        "description": "The content to display to the user."
      }
    },
    "required": ["message"]
  }
}
```

The app renders the input in its UI and returns a simple acknowledgement as the tool result. Tool inputs are never summarized. Claude Fable 5 rarely calls the tool without a system prompt instruction, so add one, limited to user-facing content and excluding narration or reasoning.